**How to log per-request activity from Claude Managed Agents events in Python**

A Managed Agents session emits events, and a few of them carry metadata that is worth writing to an application log. The plain Python function below takes one event that has already been parsed from JSON into a dict.

```python
def log_event(event: dict) -> None:
    if event["type"] == "span.model_request_end":
        usage = event["model_usage"]
        print(
            event["processed_at"], event["id"],
            "start:", event["model_request_start_id"],
            "error:", event["is_error"],
            "in:", usage["input_tokens"],
            "out:", usage["output_tokens"],
            "cache read:", usage["cache_read_input_tokens"],
            "cache creation:", usage["cache_creation_input_tokens"],
        )
    elif event["type"] == "agent.thread_context_compacted":
        print("compacted:", event.get("pre_compaction_tokens"))
```

**Model requests.** The first branch handles `span.model_request_end`. Its `model_usage` object exists for cost tracking and efficiency analysis and holds four token counts, as in `{"cache_creation_input_tokens": 0, "cache_read_input_tokens": 6656, "input_tokens": 3571, "output_tokens": 727}`. The remaining fields are `id`, `type`, the `processed_at` timestamp, the boolean `is_error`, and `model_request_start_id`, whose value is an event ID such as `"sevt_123"`.

**Compaction.** The second branch catches the moment when the conversation history was summarized to fit the context. The platform marks it with `agent.thread_context_compacted`, and `pre_compaction_tokens` indicates how much was squeezed.

**Stops.** A useful log also records why work halted. When a `session.status_idle` event arrives, write out its `stop_reason` field whole, because it is an object and not a string. Its `type` (for instance `"requires_action"`) tells what kind of further action the user has to take, and an `event_ids` array such as `["sevt_123"]` can accompany it.